A board treasurer reviewing a youth mentoring charity's new software asked whether Anthropic itself ever handles the staff's Claude conversations. The admin had already explained that the data isn't used for model training by default, but the treasurer wanted to know about everything else.

For organizations on Claude Team or Enterprise plans, Anthropic may process data for internal processes such as safety-related review, product support or incident response. These are examples of the kind of processing involved. The document that sets out the details is Anthropic's Data Processing Addendum, so the admin's best move is to give the treasurer that short summary and point to the Data Processing Addendum for the full terms. If the treasurer finds anything that differs from the charity's agreement with Anthropic, the agreement governs; for most Team plans that agreement is the Commercial Terms accepted at signup.